`limit` in the Claude Admin API's legacy reports, `usage_report/messages` and `cost_report`, counts time buckets. Its default and maximum depend on the bucket width:

| Width | Default | Maximum |
| --- | --- | --- |
| `1d` | 7 | 31 |
| `1h` | 24 | 168 |
| `1m` | 60 | 1,440 |

Follow `next_page` while `has_more` is true to get the rest. Repeated polling should stay at about once a minute, although paging can go faster.